Claude's secure sandboxed computing environment is what Skills need in order to function. For that reason, a person who wants Claude to use these packages of instructions, scripts, and resources must have one capability switched on. No particular plan is required, since every Claude plan offers Skills. The capability in question is named Code execution and file creation.